Elena's Java service runs research tasks on Managed Agents. She wants several agents working together, and her dashboard currently fetches every thread and discards the ones with the wrong status. She also carries a wrapper class whose only job is remembering how the client was configured.

Version 2.71.0 of the Anthropic Java SDK, released on 2026-10-09, covers these needs. It added workflows, multiagent configuration and thread status filtering to Managed Agents. On the client it added `options()`, which reads a client's configured options and can replace her wrapper.

That release also added types for the Chat and Cowork unified analytics metrics, and single-argument factories began accepting nested union values. One day earlier, version 2.70.0 (2026-10-08) had added getters and builders to the structured output classes, which Elena picks up in the same upgrade.